One narrow case lets message content from API-key traffic on the Claude API, or from a Claude Console workload, come back through Anthropic's Compliance API. Apart from it, such workloads yield only administrative and resource events in the Activity Feed event log, with prompts and model responses left out. That case is a flagged message, and the interface that returns it is the Safety Cases API.